**New terminal tab: is `COMPOSE_FILE` still set?**

*Yesterday I enabled the mock sign-in provider for self-hosted Claude Managed Agents. Today I opened a fresh tab in the `compose` directory. Does the setting carry over?*

No. The `export` line that adds `docker-compose.oidc.yml` to the stack holds only for the terminal where you ran it. Repeat it in every new terminal that you open for `docker compose`:

```bash
export COMPOSE_FILE=docker-compose.yml:docker-compose.oidc.yml
```

If your shell doesn't keep variables between commands, put `COMPOSE_FILE=docker-compose.yml:docker-compose.oidc.yml` in front of each `docker compose` command instead. The mock provider exists for trying the server's console, which needs single sign-on. It gives an administrator's token to anyone who reaches it, so keep only throwaway data in that stack.